# Briefing: which road trip planner failures come from enrollment or SDK age

Several failures in Anthropic's road trip planner quickstart (`anthropics/claude-quickstarts`, `managed-agents/roadtrip-planner`) trace back to what the org is enrolled in or to the installed SDK version.

**Access to the product.** An org that is not enrolled in Claude Managed Agents gets a 404 from `./agents/setup.sh` on `/v1/environments` or `/v1/vaults`. The options are to request access or to switch orgs.

**Coordinator rosters.** The planner agent's `multiagent` roster names a reviewer agent. Without enrollment in the Managed Agents update that ships such rosters, setup returns a 400 naming `multiagent` when it creates the planner. Removing the `multiagent` block from `agents/roadtrip-planner.md` yields a single-agent copy in the meantime.

**Model overrides.** The model picker relies on the `agent_with_overrides` selector. While the org's gate for it is closed, the selector is rejected as an unknown agent shape, and the 400 reads "Agent must be a non-empty Agent ID or agent_reference" or, in the older wording, "Extra inputs are not permitted". The default model is the recommended fallback until enrollment.

**Streaming.** This gate fails quietly. `event_deltas`, which requests token-by-token previews, is silently ignored when the streaming gate is closed, so replies arrive whole. An older SDK produces the same symptom, because its stream parser drops the unrecognized `event_start` / `event_delta` events. The remedy covers both causes: confirm enrollment in the update and upgrade `@anthropic-ai/sdk`.

**SDK age.** An `@anthropic-ai/sdk` install from before the 2026-07-01 Managed Agents update also shows up in `tsc`, which rejects `event_deltas`, `injection_location`, or the `lib/sessions/accumulate` import. Upgrading the package resolves it.